**Self-hosted Claude Managed Agents: can the SMTP host be written as `smtp.example.com:587`? And is an IP address allowed?**

Leave the port off. The setting `mail.host` (environment variable `CMA_MAIL__HOST`) takes the SMTP server's hostname or IP address with no port. The port has its own setting, `mail.port`, which defaults to `587`.

```yaml
mail:
  host: smtp.example.com
  from: cma-server@example.com
  recipients:
    - alerts@example.com
```

An IP address is accepted, with one condition that applies to hostnames too: the SMTP server's certificate must match whatever value you put in `mail.host`. If the certificate matches `smtp.example.com` but not the server's IP address, use the hostname. This setting is required for email and has no default value.